**Q: What should I write when asking Claude in Chrome to clean my inbox? "Delete junk" seems risky.**

Spell out what to flag, what to leave alone, and ask for a list organized by sender so you can review it before any deletion. For example:

```
Find emails I likely don't need so I can review and bulk delete.

Flag these:
- Promotional emails from retailers/brands
- Newsletters I haven't opened in 3+ months
- Automated notifications (delivered shipping updates, expired calendar reminders)
- Marketing emails from SaaS products

Don't flag:
- Emails from actual people (not automated)
- Anything with attachments
- Anything from [my company domain]

Output: Show me the list organized by sender so I can review before deleting.
```

Replace the bracketed part with your domain, and log into Gmail before starting the Claude in Chrome session.